Maria runs a small bakery and wants a simple app for taking custom cake orders, but she has never written code. She can describe what she wants in ordinary sentences and would like to start from there.

Lovable is built for that starting point. It is a software startup based in EMEA (Europe, the Middle East and Africa), and Anthropic features it in a Claude Platform customer case study. According to the case study, Lovable's product turns a plain-language description of an app into production-grade software. Maria would begin by describing the ordering app in her own words. The first result is not treated as final: users shape the app through a back-and-forth conversation, refining it until it matches what they had in mind.